**I'm designing a dashboard with a live text pane for the main agent and one for each subagent in Managed Agents. Will one connection feed all the panes?**

You'll need one connection per pane. Live previews in Claude Managed Agents, the incremental text sent while the model generates, are scoped to a thread: a connection previews only the thread it is reading. The session-level stream, `GET /v1/sessions/{id}/events/stream`, previews the primary thread, and a child thread's previews are never cross-posted there. For each subagent, open its own stream at `GET /v1/sessions/{sid}/threads/{tid}/stream` with the `event_deltas[]` parameter. Give every connection its own accumulator instance, meaning the buffer that collects deltas until the finished message arrives. `GET /v1/sessions/{sid}/threads` lists the session's threads.